Someone who has connected none of their engineering tools can still get a formatted daily standup from Anthropic's Engineering plugin. They describe their recent work, and Claude is instructed to arrange it under yesterday, today and blockers in a short, action-oriented form. This path depends only on what the user supplies, so it is always available. It is the standalone mode of the `/standup` skill in the `anthropics/knowledge-work-plugins` repository.